**I read that Cowork tasks always run in the cloud. We're on a Team plan, and my teammate's session ran on her computer. Is something misconfigured?**

Not necessarily. Look at the message box in Claude. If it shows separate **Chat** and **Cowork** options, you have the legacy experience, and on Team and Enterprise plans with that layout, Cowork sessions can run either in the cloud or on a member's computer. What you read describes the setup where chat and Cowork are combined: there, tasks started in a conversation run in the cloud on every device. A session on her computer could also be an earlier task that ran locally, since those stay there so they can be finished.